Real authentication and per-user session scoping are the two things to add before anyone tunnels the assistant-ui × Claude Managed Agents quickstart to the public internet, because the demo ships with no auth. Scoping can be done by storing a user id in each session's `metadata` and verifying it inside `ownedSession()`, the function that vets session IDs sent by the browser. Out of the box the app stays on the local machine through the `--hostname localhost` flag that `npm run dev` supplies.